To print a web-informed answer from Claude as it is generated, a Python program needs a client, a streaming request that includes the web search tool, and a loop over the incoming text. The Anthropic Python SDK supplies these as `anthropic.Anthropic()`, `client.messages.stream()` and `stream.text_stream`. Below, the model is `claude-opus-5-6` and `max_tokens` is 1024.

```python
client = anthropic.Anthropic()

with client.messages.stream(
    model="claude-opus-5-6",
    max_tokens=1024,
    tools=[{"type": "web_search_20250305", "name": "web_search", "max_uses": 5}],
    messages=[
        {"role": "user", "content": "What is the weather like in New York City today?"}
    ],
) as stream:
    for text in stream.text_stream:
        print(text, end="", flush=True)
```